**Q: If I run the morning plant pulse twice for one day, I assume I end up with two pulse day records. True?**

No, you end up with one. In the claude-for-manufacturing plugin, each pulse day record (the stored daily result of the `morning-plant-pulse` skill) has a required string field, `record_key`, of the form `<site>_<YYYY-MM-DD>`. For example:

```yaml
record_key: Fairview_2026-08-31
```

This value is the `ArtifactData` document key in `pulse_days`. A second run for the same site and day produces the same key, and the contract says that a re-run for the same day overwrites the record.